The Production Lens Audit in Claude Academy's AI Fluency for Creative Work course finishes with a decision. Having mapped what one AI tool lowers, raises, shifts and introduces at each stage of a real project, you decide honestly whether the new and shifted costs are smaller or larger than the savings. The costs in question are the course's production constraints: Time, Effort and Resources.